**Briefing: always-on thinking in Claude Sonnet 5.6 and what it means for token use**

**The change.** An Anthropic changelog entry dated December 21, 2026, and titled "Thinking is always on in Claude Sonnet 5.6" tells API developers that thinking can't be turned off on that model, whose ID is `claude-sonnet-5-6`. Thinking here means the reasoning the model carries out ahead of its answer. Anthropic calls this a breaking change from Claude Sonnet 5.5.

**Who decides how much reasoning happens.** The request field `thinking.type` controls the thinking mode. Some apps set it to `between_tools`, which skips up-front thinking, and Anthropic tells those developers to change the value to `adaptive` ahead of the move to Sonnet 5.6. Under `adaptive`, Claude Sonnet 5.6 makes its own decision about how much to reason before answering.

**How it is billed.** Thinking counts as output tokens on the bill. A team estimating output tokens for Claude Sonnet 5.6 has to include the model's reasoning along with its answers, since there is no option to switch the reasoning off.

**The control for using fewer tokens.** Anthropic points developers to `output_config.effort`, the field that sets the effort level for a request. Its guidance is to choose a lower effort level there if fewer tokens are wanted.

**The two fields side by side**

| Field | Anthropic's guidance for Claude Sonnet 5.6 |
|---|---|
| `thinking.type` | Change `between_tools` to `adaptive` before switching models |
| `output_config.effort` | Pick a lower level to use fewer tokens |